**Q: Was there a Code with Claude talk about using Claude to write mystery stories with several characters?**

Yes. Code with Claude London lists a session whose URL title reads "From idea to income: how I built an AI-powered murder mystery game business with Claude." Its description on claude.com opens with the phrase "Zero to shipped" and names the narrative problem directly: "getting Claude to produce coherent multi-character narratives with interlocking clues." Two requirements appear in that wording. The story has to stay coherent across multiple characters, and the clues have to interlock. The same description also lists a generation pipeline for print-ready PDF kits and cross-border VAT (value-added tax) compliance automated with a Claude Code agent.